**40+ tools in one agent**

With 40+ tools, a single agent often picks the wrong one, mixing up similar operations that belong to different platforms. That situation arises in an integration spanning CRM, marketing automation and messaging platforms, where each has 10-15 relevant API endpoints. The fix Anthropic describes is to divide the work among specialized agents, each given a focused toolset and a tailored prompt, which resolves the selection errors. This scenario is the multi-platform integration example in Anthropic's January 23, 2026 article "Building multi-agent systems: When and how to use them."